**How do I turn on CMS Coverage in Claude just for myself?**

As an individual Claude user, open Settings > Connectors, find "CMS Coverage", and click "Connect". That's the full setup. The path through Admin settings > Connectors is a different one, meant for organization Owners on Team and Enterprise plans.

Once connected, Claude can search the CMS Medicare Coverage Database for Medicare Part B policies. A good first prompt is "Is sacral nerve stimulation covered by Medicare for urinary incontinence?" Be aware that clicking Connect means agreeing to any third-party license agreements that apply to the returned data, and that Part A and Part D are not covered.